A platform engineer named Devon has just minted a key for a new hire on the company's LLM gateway, the service that relays Claude Code requests to the model provider. He wants proof that it works before handing it over. His earlier routing test, the same request sent with the gateway's admin key, succeeded.

Devon repeats that minimal request with the new key in place of `<developer-key>`, swapping in his gateway's URL and a model name that it routes:

```bash
curl -sS -w '\n%{http_code}\n' -X POST "https://llm-gateway.example.com/v1/messages" \
  -H "Authorization: Bearer <developer-key>" \
  -H "anthropic-version: 2023-06-01" \
  -H "content-type: application/json" \
  -d '{"model": "claude-sonnet-4-6", "max_tokens": 1, "messages": [{"role": "user", "content": "."}]}'
```

A `200` with a `content` field tells him the developer key reaches the gateway and the gateway forwards it. A `401`, given that the routing test passed, means the developer key is wrong or hasn't taken effect at the gateway yet.